**Describing an error so it can be reproduced**

Does the failure happen on every run or only sometimes? Which command triggers it and prints the stack trace? Are there steps to follow before it appears? Answers to these three questions belong in your message whenever you ask Claude Code to fix a bug. Stating the command, the reproduction steps and the error's consistent or intermittent nature is the recommended practice in Claude Code's bug-fixing workflow.